A software architect at an events agency is reviewing a design that saves whatever Zoom returns when a meeting is created and never updates the record afterward. He wonders whether that single reply is enough to track what happens to the meeting.

The Zoom plugin's reference "Distributed Meeting Creation and Event Processing with Fallbacks", in the GitHub repository anthropics/knowledge-work-plugins, sets a distributed state rule for this case: "Meeting state is event-sourced or projection-based, not only request-response based."

Its architecture is built around that rule. The command plane handles REST meeting creation and update calls, while the event plane handles webhook ingestion and asynchronous projection, meaning that state is built up from incoming events. In the reference topology, a webhook passes signature verification and URL validation, enters a queue (Kafka, SQS or Rabbit), and is processed by projection workers that write to the Meeting State Store.